**Where's the button to move our Claude Enterprise org off Standard/Premium seats? And will there be downtime?**

There is no button. Anthropic runs the migration manually, and an admin doesn't have to do anything to start it. On the migration date, Anthropic converts every Standard and Premium seat in your Claude Enterprise organization into the single replacement type, the Claude Enterprise seat.

As for downtime, plan on a disruption. While Anthropic is moving your organization to the new consumption model, where usage is billed at API sticker price, your users may be unable to reach Claude. It is worth telling them beforehand so that a temporary loss of access on that day doesn't come as a surprise.